**"You should know" isn't listed in `/plugin`. Why?**

Provided your organization has it available, Claude Code lists this built-in mod (a plugin that shows notes about things you might have missed, v2.1.287 or later) only on a direct connection to the Claude API, using either a claude.ai account or a Console API key. It stays out of `/plugin` if you connect through an LLM gateway or a Claude apps gateway, or if an `apiKeyHelper` supplies your key.

A direct connection alone doesn't guarantee it. The mod is also absent from sessions that don't fetch the feature flags it relies on, such as one with `DISABLE_TELEMETRY` set, and from a first session after an install or upgrade whose flags haven't arrived yet.